**Q: A colleague said Honeylove cut its escalations in half with Assembled Assist. Does that hold up?**

Not for Honeylove. Anthropic's case study of Assembled reports that after 5 months of using Assembled Assist, the Claude-powered AI agent and copilot, Honeylove's escalations decreased by 20%. Over the same period its solves per hour increased by 54%, and CSAT (customer satisfaction score) for AI-powered responses increased by 18%. The reduction of over 50% in escalations that your colleague may be remembering is one of the case study's overall results for Assembled Assist, not Honeylove's own figure.